**`fallbacks` and its `"default"` mode**

The `fallbacks` parameter of the Claude API gained a `"default"` mode on July 24, 2026. In this mode, server-side fallback, then in beta, applied Anthropic's recommended fallback models according to the category of the refusal. The mode required its own beta header:

```
anthropic-beta: server-side-fallback-2026-07-01
```

A later change on January 4, 2027, stopped server-side fallback from retrying `general_harms` and `reasoning_extraction` refusals on any model.